"0 plugins found" reads the email that a brewery chain's automation sent after dry-running its plugin collection against Claude Enterprise. The repository plainly holds several, so the number looks absurd.

In a Plugins API marketplace validation report, `total_plugin_count` is the number of plugins that `marketplace.json` declares, and it is `0` when that file could not be read. The explanation sits in two other fields. `manifest_error` and `manifest_error_code` are set when nothing could be validated, which happens when the source could not be read or when `marketplace.json` is missing, malformed, or over a limit.

The email template should test `manifest_error_code` first. When it is set, the message should show `manifest_error` in place of a count. When it is `null`, the count and the per-plugin findings describe real content. The fields are the same for `validate_repository` and `validate_archive`, both for Claude Enterprise organizations only.